A paralegal at a medical device distributor has been asked to get a demand letter out before the weekend. She assumes that the assistant which wrote the letter will also email it to the other side once the attorney approves the wording.

It will not. The `/demand-draft` skill, part of the litigation-legal plugin in Anthropic's claude-for-legal repository, lists sending among the things it does not do: "Drafting only. The user sends." The skill has Claude present the draft in chat, write the approved `.docx` and produce a post-send checklist, and delivery is left to a person.

The reviewer note that the skill attaches to each draft explains the stakes. Sending may constitute an attorney communication, may create implications under FRE 408 (the settlement-communication rule) or a state equivalent, and may start the clock on disputes, counterclaims and statutes. A licensed attorney reviews, edits and takes professional responsibility first.